**Q: Am I right that my code should wait for a ready signal before calling Zoom Campaign SDK methods? They keep throwing.**

Yes. That is the first check in the Zoom plugin's Contact Center troubleshooting guide, "Common Drift and Breaks": add a ready gate before method calls, so that nothing is called until `zoomCampaignSdk:ready` has fired. The guide lists two more checks for methods that throw. Validate the key, the environment and the script URL, because an invalid API key or missing campaign configuration is a likely cause. Then validate the CSP (Content Security Policy) and domain allow lists, since the script may be blocked. The Zoom plugin is a partner-built Claude plugin in anthropics/knowledge-work-plugins.